**Top-level fields of a Get Slack Channel response**

Get Slack Channel is the Claude API's beta endpoint for reading one Slack channel set up for Claude Tag. Its example 200 response is a JSON object with seven top-level fields: `id`, `created_at`, `updated_at`, `settings`, `slack`, `sources` and `type`. The `type` field is set to `"slack_channel"`. Three of the fields, namely `settings`, `slack` and `sources`, are nested objects, and the two `_at` fields hold timestamps such as `"2019-12-27T18:11:19.117Z"`.